**Diagnostics in the Create in AWS step**

The **Create in AWS** step in the Claude Console shows two read-only commands below the deploy command. They help find why a CloudFormation deploy failed when you set up Amazon S3 customer-owned storage for Enterprise Frontier Safeguards (EFS, in beta), for failures other than an `Fn::Select` error. The stack's **Events** tab in the AWS CloudFormation console is an alternative. If the reason still isn't clear, send all of the output to your Anthropic account team. Don't add `--debug` to any command, because debug output can include your AWS session token.